**Operational data in Hosted on Azure deployments**

Operational data, for Claude deployments in Microsoft Foundry that use the Hosted on Azure option, is stored on Anthropic's systems outside Azure. This data contains no prompts or completions. Examples are safety classifier scores, identifiers, and usage and billing data. Prompts and completions are treated differently: Anthropic processes them on Azure infrastructure. The distinction applies when such a deployment serves Claude Desktop on third-party (3P) mode.